**Is the agent the only thing that can change a memory store?**

*I believed memories in Claude Managed Agents were written solely by the agent through its mounted files, so fixing one meant prompting it to.*

Your own code can manage them directly. The host-side calls under `client.beta.memory_stores.memories` (Python SDK naming) serve review workflows, correcting bad memories, and seeding a store out-of-band. Use `list` to see what a store holds, `retrieve` to read one memory by ID, `create` to add a memory at a new path, and `update` to change an existing memory's content or path.

Memory stores are in public beta, and the SDK sets `agent-memory-2026-07-22` automatically. Don't add `managed-agents-2026-04-01` to these calls, because sending both headers returns a 400. In an archived store, memories can still be read but can't be created or updated.